To learn whether SCIM provisioning and SAML single sign-on are sending Claude different addresses, an admin of a Claude Enterprise plan or SCIM-provisioned Console organization gathers three pieces of information in the Google Admin console. One is an affected person's Primary email alongside their Alias emails, listed in Directory → Users → [User]. Another is where the SAML email value comes from, shown in the Claude app's SAML attribute mapping section. The third is the attribute that SCIM uses for email, found under Apps → Web and mobile apps → [Claude app] → Auto-provisioning.